**Is the built-in toolset in Claude Managed Agents stable on any model yet? I'd rather pick whichever model has it out of beta.**

No model has it out of beta. The agent toolset, meaning the set of built-in tools that Claude can use autonomously inside a Claude Managed Agents session, carries beta status on every model, so model choice won't change that. The toolset consists of `bash` for shell commands, `read`, `write` and `edit` for files, `glob` for file pattern matching, `grep` for regex text search, and `web_fetch` and `web_search` for the web. You turn on the whole set with `agent_toolset_20260401` when creating an agent, and all eight tools are enabled by default, although Amazon Bedrock doesn't offer the two web tools.